Trying out an access token from the `ant` CLI takes only a small JSON payload sent to the Claude Messages API. One short user message, a model name and a token limit are enough. These go in the `messages`, `model` and `max_tokens` fields, and the whole object follows the `-d` option of `curl`. This example targets `claude-opus-5-6`:

```bash
curl https://api.anthropic.com/v1/messages \
  -H "Authorization: Bearer $(ant auth print-credentials --access-token)" \
  -H "anthropic-version: 2026-10-21" \
  -H "content-type: application/json" \
  -d '{"model": "claude-opus-5-6", "max_tokens": 256, "messages": [{"role": "user", "content": "hi"}]}'
```